**Decision guide: diagnosing a Zoom Meeting SDK for Windows project**

The partner-built Zoom plugin for Claude has a skill for the Zoom Meeting SDK for Windows, a native C++ SDK, that pairs common failures with fixes. The questions below sort a failure into one of its categories.

**Does the build fail?** Errors that mention `uint32_t` or `AudioType` are fixed by correcting the include order. An abstract class error is fixed by implementing all the virtual methods of the interface.

**Does the program build, but then time out or stay silent?** The skill names three symptoms of a missing Windows message loop: an authentication timeout that occurs even with a valid JWT, a meeting join timeout, and an absence of callback events. It warns that this appears to be a network or auth issue when it is a message loop issue. The remedy is to add the loop, which retrieves and dispatches queued Windows messages:

```cpp
MSG msg;
while (!g_exit) {
    while (PeekMessage(&msg, NULL, 0, 0, PM_REMOVE)) {
        if (msg.message == WM_QUIT) {
            g_exit = true;
            break;
        }
        TranslateMessage(&msg);
        DispatchMessage(&msg);
    }
    std::this_thread::sleep_for(std::chrono::milliseconds(100));
}
```

Every message other than `WM_QUIT` goes through `TranslateMessage` and `DispatchMessage`, while `WM_QUIT` sets the exit flag and breaks out of the inner loop. The 100-millisecond sleep keeps the outer loop from busy-waiting.

**Does authentication fail?** The skill treats this as a separate entry from the timeout and says to check the JWT token and the error codes.

**Do video frames never arrive?** `StartRawRecording()` has to be called first.